A junior developer, Oluwaseun, has been asked to show stored shop data on a hardware store's StoreConnect pages. His guesses at attribute names haven't worked, and he wants guidance on the exact names and on the tags available in templates.

He should look to `storeconnect-liquid`, one of the skills in the StoreConnect Agent Skills plugin for Claude. It covers writing StoreConnect Liquid template logic and reading record data. On the data side it deals with Drops and their exact attributes, which is what his guessing was standing in for. The tags it covers include these five:

```liquid
{% query %}
{% cache %}
{% component %}
{% paginate %}
{% update %}
```

Search pages are in its scope as well, which will matter if Oluwaseun's next ticket concerns the shop's search results.